When a multiagent Claude Managed Agents session hits its budget cap, the pause can be reported at two levels. A paused subagent thread triggers `session.thread_idled`, the same child-thread-only webhook used when a subagent needs input. A pause of the entire session adds the `session.status_idled` webhook, and the event stream shows `session.status_idle` with `stop_reason: budget_reached`. That session-level budget report does not hold if some other thread has a pending tool ask, since the ask takes priority over the cap there.